# Design note: bounding spend for Claude Managed Agents sessions

**Goal.** No single session of our research agent, which runs on Claude Managed Agents with Claude Sonnet 5.5, should spend without limit.

**Decision.** We set a session budget, a hard cap in dollars that the platform itself enforces. It applies to the session's list cost, which covers three metered items: tokens, web searches and the time the session runs. The amount is given in cents, so "500" means $5. Any model with a list price supports the budget. Sessions started by a deployment each receive the same budget.

**Behavior at the cap.** The session pauses with `stop_reason: budget_reached`. This can happen at the cap or a fraction beyond it, so our reports allow for a slight overshoot. An operator who wants the work finished raises the budget, which resumes the session.

**Relation to other limits.** `max_tokens` does a separate job: it bounds how long one response can be, while the session budget bounds what a whole session spends. We set each control where it applies and keep a workspace spend limit behind them as the final backstop.

**Spending less under the cap.** Our prompt asks for short answers. An output token on Claude Sonnet 5.5 is priced at five times an input token, as it is on Claude Haiku 5.5, Claude Opus 5.5, Claude Fable 5.2 and Claude Fable 5.1. An agent loop adds to that cost, because each token the model writes returns as input on every later turn, and a long answer is paid for repeatedly.